A site reliability engineer wants to confirm that a 6 a.m. agent job produced a record for every day of the quarter. Matching on record timestamps is proving awkward, and she wonders whether she also needs logic to remove duplicates. For scheduled runs in Claude Managed Agents (beta), `GET /v1/deployment_runs` supplies a better key: `scheduled_at`, found in `trigger_context` when its `type` is `"schedule"`.

This value is the UTC instant at which the deployment's cron expression matched in the configured timezone, before jitter (a variation in firing time) is applied. It differs in meaning from `created_at`, which is when the run record was persisted. At most one run is recorded per (`deployment_id`, `scheduled_at`) pair. She converts each expected 6 a.m. slot from the configured timezone to UTC and looks for the matching pair, knowing that a slot cannot have two records.